**Running local scheduled tasks on the organization's model**

When an organization sets a model in managed settings and a user's account can use it, a Claude Code Desktop task with **Only on this computer** turned on can start its runs on that model. One exception applies: a catch-up run that begins as the app opens may use the runtime default for the account. The choice to keep is **Default** in the model menu, which appears as, for instance, **Default · Sonnet 4.6**, or as **Default · Set by admin** when Desktop is unable to name the model.